Someone who keeps data in Denodo Virtual DataPort and wants to query it with AI from Claude Desktop needs a bridge between the two. The Claude marketplace lists an extension for this job that uses MCP as the connection method and reaches the database through a running Denodo MCP Server. That extension is named the Denodo MCP Connector.